**How to Start and Resume Work with the AWS Transform Plugin**

The AWS Transform plugin, found in the Claude plugin marketplace at claude.com/marketplace/plugins/aws-transform, uses guided, multi-phase workflows to migrate, modernize, and upgrade codebases to AWS. You operate it by asking Claude to perform a migration or an analysis task.

**1. Decide whether you want a migration or an analysis.** A migration or upgrade moves code, machines, or a database to a new target. An analysis examines your repositories for problems.

**2. For a migration or upgrade, name it in your request.** The marketplace listing offers these example prompts:

- `migrate .NET Framework to .NET 8` starts a guided .NET modernization.
- `convert SQL Server to Aurora` plans and executes a database migration.
- `modernize my mainframe COBOL` transforms COBOL to Java.
- `move VMware to EC2` migrates virtual machines to AWS.
- `upgrade Java to version 21` upgrades language and SDK versions.

**3. For an analysis, say what to look for.** Two example prompts cover this case:

- `assess this codebase for tech debt` runs continuous modernization analysis, which is the plugin's scan of repositories for tech debt, security vulnerabilities, and upgrade opportunities.
- `find security vulnerabilities in my repos` scans for CVEs and security issues.

**4. Continue in a later session if the work is unfinished.** The plugin persists state between sessions, so you can resume a migration from the point where you left off.